Saving a private Claude artifact that was built outside a chat still leaves a trace in the Compliance API activity feed, and for some artifacts so does editing stored content without creating a new version. Counting these entries does not reliably count saves, because such edits and the automatic saves of an ongoing editing session may be logged periodically per person. In GET `/v1/compliance/activities` results, all of these entries have the type `claude_artifact_published`.